For an incoming payment, TRES already holds ranked invoice suggestions computed on its backend, so the `tres-invoice-bill-matching` skill in the TRES Finance plugin for Claude Code asks for those before searching on its own. It requests the first 10 with a minimum score of 0.3, ordered by `"-score"`, and reads `score`, `confidenceTier` and `scoreBreakdown { txHashMatch primaryMatchFactors }`. Outgoing payments have no equivalent: no bill-suggestion query is exposed in the schema, and bills use the fallback search immediately. The invoice-only query is:

```graphql
subTransactionToInvoiceMatchSuggestions(
  subTransactionId_In: $subTxIds, minScore: 0.3, ordering: "-score", first: 10
)
```